**Picking a time slot for a nightly invoicing agent that must not run twice or skip a day. Any hours to avoid?**

Avoid 1-3 AM local time, or schedule in UTC. Claude Managed Agents scheduled deployments (beta, `managed-agents-2026-04-01`) match the cron expression against literal wall-clock time, which causes two edge cases at daylight saving changes. On the spring-forward day, a time that doesn't exist, such as 2 AM, is skipped. On the fall-back day, a time that occurs twice fires twice, which for invoicing means a duplicate run. This schedule sits outside the risky window:

```json
{ "type": "cron", "expression": "0 4 * * *", "timezone": "America/New_York" }
```